**`CLAUDE_CODE_FORK_SUBAGENT=0` in Claude Code 2.1.328**

`CLAUDE_CODE_FORK_SUBAGENT=0` is an environment setting whose effects changed in Claude Code 2.1.328. When it is set, subagents in `claude -p`, the Agent SDK, desktop and VS Code wait for their own subagents by default. In `claude -p`, a background subagent and the subagents it waits for are counted against one 10-minute wait. For longer chains, raise `CLAUDE_CODE_PRINT_BG_WAIT_CEILING_MS`.

```
CLAUDE_CODE_FORK_SUBAGENT=0
```